**Grouping Claude usage results by `api_key_id`**

`api_key_id` is a grouping option in the Usage and Cost Analytics API. Results grouped this way show the usage of each Developer API key separately, which helps in spotting a key that has leaked. This API suits the job better than OpenTelemetry spans do, because it also counts Claude API requests that have no spans, typically within 4 hours. Spans are delivered on a best-effort basis, and a caller can suppress them through the sampled flag in the `traceparent` header.